Jeff Rubin, Syracuse University's Senior Vice President and Chief Digital Officer, recalled in Anthropic's customer Q&A that when he grew up in the late '70s and '80s he had an encyclopedia, and it was the boundary of what one could know. Then came Google, Wikipedia and now AI. Rubin said he no longer allows the words "I don't know" in his household, because today's generation has access to so much more than any previous one had.